Through the Admin API, `read:compliance_org_data` reads more than the organization metadata it exposes in Claude's Compliance API. A Compliance Access Key with this scope also reads the organization's plugins and plugin marketplaces, including members' personal plugins and their files. Connectors and members' connector requests are readable too, in beta. Members are identified in these reads: they carry user IDs, and some carry names and email addresses.